**Ultrareview and third-party providers**

Ultrareview is Claude Code's research preview feature that sends a fleet of reviewer agents through a branch or pull request in a cloud sandbox. It isn't available on these providers:

* Amazon Bedrock
* Google Cloud's Agent Platform
* Microsoft Foundry

The command still does something there. On any of the three, `/code-review ultra` runs a local review in your session in place of the cloud review.